Professors Rick Dakan (Ringling College of Art and Design) and Joseph Feller (University College Cork) are the authors of The AI Fluency Framework. They partnered with Anthropic on a course built on that framework, with partial support from the Higher Education Authority in Ireland via the National Forum for the Enhancement of Teaching and Learning. The resulting Claude Academy course is "AI Fluency for educators".